**Q: Am I right that the law-student plugin keeps my profile in an ordinary text file I can open and edit myself?**

Yes. The cold-start-interview skill of the law-student plugin, part of Anthropic's claude-for-legal repository, writes your practice profile (its record of your classes, bar plans and learning style) to a plain text file that you can read and edit directly. The finished configuration lives here:

```
~/.claude/plugins/config/claude-for-legal/law-student/CLAUDE.md
```

Its structure follows a template that ships with the plugin, at `${CLAUDE_PLUGIN_ROOT}/CLAUDE.md`. Expect the file to be brief, because the skill tells Claude to keep the profile short on the grounds that it is about one person.